**Billing and usage pages: where are they in the new Claude org settings menu?**

Both are under Spend. In the new Organization settings menu for Claude's Team and Enterprise plans, pages are grouped into sections, and Spend is the section that holds Billing and Usage. Select "Spend" in the menu to show them. Organizations with a History page will find it there as well, under the name Billing history. One limit applies: the new menu shows you only the pages you already had, so Billing or Usage appears for you only if it did before.